Malpractice-aware warnings on case deadlines are a feature of the legal-clinic plugin in Anthropic's Claude for Legal, and the command that tracks those deadlines is `/legal-clinic:deadlines`. The same plugin can also report where a case stands in a version suited to its audience, whether that is the client, the professor or a court-ready version. That audience-based report comes from `/legal-clinic:status`.